Claude Code CLI settings, memory, and local sessions that belong to an individual developer need no import when an organization moves from Claude Enterprise to Claude Desktop on 3P (Claude Desktop on a third-party provider). They already live on the developer's computer and should be left in place. Organization-managed settings and skills synced from claude.ai are an exception, since they work differently.